**Reading and updating a profile's Google data controls in Rust**

Both reading and changing the Google provider data controls of a user profile yield the same type in the Anthropic Rust SDK, `BetaGoogleManagedDataControls`. The two operations share `/v1/user_profiles/{user_profile_id}/providers/google/data_controls`, with `GET` for reading and `POST` for changing. Reading is `retrieve`, which accepts `DataControlRetrieveParams`, and changing is `update`, which accepts `DataControlUpdateParams`. The beta client holding them is `client.beta().user_profiles().providers().google().data_controls()`.

```rust
// changes is a DataControlUpdateParams
client
    .beta()
    .user_profiles()
    .providers()
    .google()
    .data_controls()
    .update(changes)
    .await
```